**Started a chat on my Claude plan, switched to a Console API key, and now Claude Code stops instead of continuing. Why, and how do I get past it?**

This is a change in Claude Code 2.1.348. Both VS Code and `claude -p` now stop before a chat from a Claude plan continues on a Console API key. How you go on depends on where you are working:

- In VS Code, use `/fork`.
- With `claude -p`, pass either `--fork-session` or `--allow-account-switch`.

The `/fork` command is the VS Code route, and the two flags are the routes for `claude -p`.